Say a review of freshly reorganized agent memory turns up one entry with the wrong indentation preference. Writing that correction into the `instructions` of a dream, the research preview memory-curation job of Claude Managed Agents on the Claude API, is the wrong approach, as line-specific directives there usually leave the text unchanged. The entry should be changed in the dream's output memory store itself, using the Memory Stores API.